**Q: Our wiki says Claude only thinks when the Java request asks for it. It was written for Opus 4.7. Still accurate for Opus 5?**

That page needs an update. On Claude Opus 4.7 and Claude Opus 4.8, a request with no `.thinking(...)` call meant no thinking. On Claude Opus 5 the default is reversed: thinking is on, and the bare request runs adaptive thinking, where Claude decides when and how much to think. The result is the same as sending `ThinkingConfigAdaptive` explicitly.

So a builder chain with just `.model(...)`, `.maxTokens(...)` and `.addUserMessage(...)` gives no thinking on Opus 4.7 and 4.8 and adaptive thinking on Opus 5. Turning it off on Claude Opus 5 takes `ThinkingConfigDisabled`, which is accepted only at effort `HIGH` or lower and returns a 400 with `XHIGH` or `MAX`.